Ten requests per minute is all an organization gets for plugin marketplace validation in the Claude Plugins API, with archive checks and repository checks drawing on one pool. Six archive checks in a minute, for example, leave four for repositories. Although it is a `POST`, each call to Validate Plugin Marketplace Archive also uses up one of the 300 per minute shared by Plugins API `GET` requests. Access is limited to Claude Enterprise organizations without HIPAA readiness enabled.